`~~e-signature` is how files in the legal plugin of Anthropic's knowledge-work-plugins repository refer to the electronic signature tool that a user connects. The plugin includes a DocuSign MCP server for this category. Its CONNECTORS.md lists Adobe Sign as another option, and it states that any MCP server in a given category works.